`client.messages.create()` drives a basic hand-written Messages API agent loop in Python. Each pass appends the assistant content, exits on `"end_turn"`, and otherwise answers every `tool_use` block with a `tool_result`. In this simplified version, `task`, `tools` and `execute_tool` come from your own code.

```python
messages = [{"role": "user", "content": task}]
while True:
    response = client.messages.create(
        model="claude-opus-5-6",
        max_tokens=1024,
        messages=messages,
        tools=tools,
    )
    messages.append({"role": "assistant", "content": response.content})
    if response.stop_reason == "end_turn":
        break
    for block in response.content:
        if block.type == "tool_use":
            result = execute_tool(block.name, block.input)
            messages.append(
                {
                    "role": "user",
                    "content": [
                        {
                            "type": "tool_result",
                            "tool_use_id": block.id,
                            "content": result,
                        }
                    ],
                }
            )
```